Least privilege in the self-hosted Docker sandbox of the MongoDB Atlas cookbook for Claude Managed Agents means keeping the raw connection string away from the agent. By default `MONGO_URI` is readable, because `bash` executes in the same container, an arrangement the README accepts for trusted tasks. Separately, the MongoDB shell is an option once `mongosh` is installed in the image from MongoDB's apt repo, invoked as `mongosh "$MONGO_URI" --eval '…'`. To narrow access, the README advises replacing the built-in toolset with one's own worker tool exposing `mongo_query(...)`.